Setting up and extending Anthropic's Small Business plugin can begin with nothing connected. A brand can be described in plain words, with the house default applied on skip, through `brand-style`, which may also read the website via WebFetch. An interview that recommends what to connect is the fallback of `smb-onboard`. Emergent and Zapier are optional for `build-connector`, and `build-agent` optionally uses whatever it is building against. These four connector-free skills form the group that the plugin's connector map labels "Build & meta."